A support engineer named Ravi gets a message from a teammate: "What happened to this guide?" followed by a share link. His lookup tool searches activity records by guide title and finds nothing.

Title search can't succeed here. In the `claude_code_team_onboarding_guide_updated` activity of the Claude Compliance API feed (`GET /v1/compliance/activities`), which records the creation, update or deletion of a Claude Code team onboarding guide, `guide_name` is withdrawn and never populated.

Two other fields identify the guide. The required `guide_short_code` is the public URL handle shown in the share link, so Ravi can take the handle from his teammate's link and match on it. The optional `guide_id` is the guide's tagged ID, and it can be missing or null. Ravi switches his tool to `guide_short_code`, the one identifier that is required on this activity.